Someone who wants to turn a conversation with Claude into a live app, website, dashboard or report can look in the Claude marketplace on claude.com for a plugin made for that purpose. One such listing promises to "Build and put unlimited apps, websites, dashboards and reports online, free and secure, right from Claude." That claim belongs to the listing for Tiniest Cloud, which says the building and publishing are done with the Tiniest Cloud connector.